**Briefing: Reading the Controller List for Zoom Windows Meeting SDK v6.7.2**

The Zoom plugin in Anthropic's knowledge-work-plugins repository includes an architecture guide that catalogues the feature controllers of the Zoom Windows Meeting SDK. A controller is the object through which an application uses one feature, and the guide says 35+ of them are available through `IMeetingService`. Its numbered catalogue carries the heading "35 controllers as of SDK v6.7.2" and closes by saying that more will arrive in future versions.

**One entry is deprecated.** `GetMeetingSmartSummaryController()`, for smart summary, carries that label. AI features appear elsewhere in the list under `GetMeetingAICompanionController()`, which returns the AI Companion interface `IMeetingAICompanionController`.

**One entry is named two ways.** The catalogue lists E2E encryption under `GetMeetingEncryptionController()`, whereas the guide's code example gets `IMeetingEncryptionController` from `GetInMeetingEncryptionController()`.

**Four entries break the usual `GetMeeting[Feature]Controller()` form.** These are `GetUIController()` for UI controls, `GetAnnotationController()` for annotations, `GetH323Helper()` for H.323 support and `GetMeetingPhoneHelper()` for phone dial-in.

**Further entries cover more specialised features:**
- `GetMeetingRawArchivingController()` handles raw archiving.
- `GetMeetingReminderController()` handles meeting reminders.
- `GetMeetingRealNameAuthController()` handles real name auth.
- `GetMeetingAANController()` is labelled Auto Accept Notification in the guide.
- `GetMeetingImmersiveController()` handles immersive view.
- `GetMeetingDocsController()` handles documents.
- `GetMeetingIndicatorController()` handles meeting indicators.
- `GetMeetingProductionStudioController()` handles production studio.